Kris Efland, VP of Engineering at the speech-model company Deepgram, offered a forecast in Anthropic's case study of Deepgram's rebuild on Claude. "The future is agents driving not just code authoring but infrastructure, deployment, testing, and support triage," Efland said, "with humans in the loop to defend product integrity as non-negotiable." The statement is Efland's own prediction about where agent use is heading.